Tomás, a paralegal, uploaded a Claude plugin that formats contract summaries, and two attorneys want it this afternoon. He has started drafting a request to the firm's Claude Owner, assuming that someone has to approve the handoff and that it will take days.

He can skip the request. On a Claude Team or Enterprise plan, **Share** lets him give a plugin he created or uploaded to specific people in his organization himself. No Owner takes part, and nothing is published or reviewed. He opens the plugin, selects **Share**, adds the two attorneys and confirms.

This applies only to his own plugins, not ones added from a marketplace or provided by the organization. If the dialog says "Direct sharing is turned off for your organization", sharing between members is off for the organization or his role, and he has to ask an Owner to turn it on.